**Getting a 404 while updating a customer's key or bucket**

A 404 error on calls that update an end customer's own key and bucket settings is something to raise with the Anthropic account team. For credentials, a platform offering Enterprise Frontier Safeguards (EFS, beta) on Claude Models on Google Cloud (Google managed) makes these calls with an access token. The token can come from a user or from a service account, provided it has the admin role in the platform's Anthropic organization. The calls belong to the data controls API, which is in beta.